# Troubleshooting RBAC custom role records in the Claude Compliance API

These entries cover activities for RBAC (role-based access control) custom roles, as listed by `GET /v1/compliance/activities` in the Claude Compliance API.

## The same permission seems to have been added twice

Repeated `rbac_role_permission_added` activities are expected after a retry. A request writes one activity for every permission it asks to add, even those the role held already, so that a retried request still leaves a complete audit record. Counting these activities can overstate the number of new permissions. Compare `role_id`, `resource_type`, `resource_id` and `action` (the action permitted on the resource) to find repeats.

## A removal is logged for a permission that the role lacked

The type `rbac_role_permission_removed` records a permission being removed from a custom role. It follows the matching rule: one activity per permission that the request asks to remove, including any the role already lacked.

## A deleted role has no name

An admin's deletion of a custom role is recorded as `rbac_role_deleted`, which includes `role_id` and has no `role_name` field. The name is present on `rbac_role_created`, the record of an admin creating the role, which carries both fields. Matching on `role_id` gives the name that the role was created with.

## A grant shows as requested, but its status is unclear

The activity `rbac_role_grant_updated` covers an admin requesting a capability grant for a role or removing one. It contains `role_id`, `grant_type` (the type of capability grant) and an `action` of `"requested"`, `"removed"` or `"unspecified"`. A value of `"requested"` does not show that the grant is active, because the activity records only the admin's change, and whether the grant is in effect is reported separately.